Moving a workload that relies on uploaded files from the Claude API to Claude Platform on AWS, or to Claude Models on Google Cloud (Anthropic managed), leaves the listed support unchanged. Citing a `file_id` in a Messages API content block is Available on all three, and so is mounting a file in a Managed Agents session's sandbox. Every model is covered in both cases. The feature behind these uploads is the Files API, and the three platforms share one set of availability entries for it.